**Is there some grand total I can reconcile my per-project, per-code cost rows against?**

Yes. Repeat your Usage and Cost Analytics API cost request without either group-by value (`claude_project_id` and `tags.claude_project[cost_code]`). The response is one row covering the entire date range. With the Python SDK:

```python
client = anthropic.Anthropic()

total_rows = client.beta.organization.analytics.cost.list(
    starting_at="2026-11-01T00:00:00Z",
    ending_at="2026-12-01T00:00:00Z",
    limit=1000,
)

for row in total_rows:
    print(row.cost.amount)
```

Sum the `amount` values of every row in the grouped report, across all pages, and compare. The two figures should agree except for rounding in the last few decimal places, and amounts are decimal strings in cents. A larger gap needs investigating. Grouping by project and project tag is in beta for Claude Enterprise organizations with access to project tags.